Container memory for a Claude apps gateway should be sized for the number of requests open at peak. Every open request holds memory in the gateway process, both while it streams and while it waits for a free upstream slot. Keeping the concurrent upstream request limit at its default of 256 doesn't cap that usage: waiting requests keep their request bodies, so memory on an overloaded replica still grows. A replica that runs out of memory is killed and drops every stream it holds.